Aisha, a Global Admin at a regional hospital supplier, has been asked by a colleague to approve sign-in for the Claude Office add-in. She has never done this approval before and asks what will appear on her screen.

Her colleague runs `/claude-for-msft-365-install:consent` from the claude-for-msft-365-install plugin. The command tells Claude to print the Entra SSO admin consent URL and to say that it should be opened in a browser where a Global Admin for the tenant is signed in. Aisha's browser meets that condition.

Opening the link brings up a permissions screen that lists what the add-in reads: the user profile and extension attributes. After she clicks **Accept**, she lands on a confirmation page with the message "Admin consent granted, you can close this tab." This consent is needed only when the manifest sets `entra_sso=1`.